**Wearable devices and health data types in Claude for Android**

Claude for Android reads categories such as activity, workouts, vitals and sleep from Health Connect, Android's centralized health data platform. Some data types require a compatible wearable device, like a Fitbit or Samsung Galaxy Watch. Lacking such a device can explain why health data seems incomplete. The Health Connect integration is in beta and limited to Pro, Max, and Ultra plans, US users, and Android 14 or later.